A Claude Code session behind the self-hosted Agent Proxy (public beta) runs as the same user as the runner that hosts it. That lets the session read the secret that the runner starts with, and it may also be able to read the runner's environment and any file that user can read. Some tokens on the runner work without the proxy, among them that startup secret and some of a session's tokens. To contain this, keep the runner egress rule in place and limit the runner's privileges, secrets, and host access.